Before finalizing in the FULL proof tail, a math-proof siege run sends out one last wave of workers, and a judge first decides what it contains. The contents are at most MAX_COMMIT files of the form r3_q{k}.md and precisely one r3_verify.md, all in the run directory. They run together as a single wave, which is not screened. In `/math-proof:siege`, writing those files is the select step, handled by one `math-proof-judge` with the SELECT BRIEF, and running them is the commit wave.